# Case study: refused on the last afternoon of the month

On the 31st, a reporting app starts a large run of parallel Claude API requests for Tailspin, a customer connected through Linked billing (Claude Platform OAuth, beta). Midway, requests fail with `linked_organization_spend_limit_reached`.

**What the developer knows.** Very little. The error can come from the app's spend cap (the monthly US dollar limit on what this app bills Tailspin), from the organization's **Monthly spend limit**, or from a lack of credit that can pay, and it doesn't say which. The cap and its usage are hidden from the app. The developer asks Tailspin to check all three.

**What Tailspin finds.** The cause is the app's $400 cap. Anthropic emails Admin and Billing members at 80 percent, here $320, and again at the cap. Only a $0 cap, which refuses every request, goes without these emails.

**Why the numbers look odd.** The counted total went past $400, because the request that crossed the line was served and those already running finished; many concurrent requests enlarge that excess. Tailspin also has a negotiated discount, while the cap counts token costs and web search fees at list prices, so the cap can be reached before the bill gets there.

**The choices.**

- Wait. Refusals end at 00:00 UTC on the first day of the next month, which for an office at UTC-5 is 19:00 that evening.
- Raise or remove the cap on the Linked platforms page. The Console takes whole dollars, with no practical maximum for a live app, and the change applies in about a minute.